# Design Note: Presenting an Analytics Dashboard from an MCP Server

**Background.** A Model Context Protocol (MCP) server has an analytics tool. Users ask for numbers in a chat host and then want to explore them. Three designs are possible.

**Option A: a traditional MCP tool.** The tool returns text, images, resources or structured data, which the host shows in the conversation. Users can read the output, but it gives them no interface to work with.

**Option B: a standalone web app.** The conversation supplies a link. Users must switch tabs, may lose their place and may later wonder which thread had the dashboard.

**Option C: an MCP App.** The tool declares a reference to an interactive UI in its tool description, and the host renders that UI in place, next to the discussion that produced it.

**Runtime behavior of option C.** The agent, which makes tool calls on the host side, sends `tools/call` to the server and pushes the result into the app's iframe. When a user interacts with the dashboard, the app issues a `tools/call` request to the agent. The agent forwards it to the server and hands the fresh data back to the app. The app can also send the agent a context update.

**Decision.** Option C, because this dashboard is meant to be tightly integrated with the LLM-based conversation, where MCP Apps are a much better tool.

**When to revisit.** MCP Apps offer four advantages: context preservation, bidirectional data flow, integration with host capabilities and sandbox security guarantees. For a use case that benefits from none of them, a regular web app might be simpler.